**New to this: I never set a thinking option, yet some responses involve thinking and others don't. Did I misconfigure something?**

Probably not. Omitting the option leaves thinking at the model's default rather than turning it off, and in Anthropic's 20-issue triage job the models then used it on only part of the requests. With no thinking option set, Claude Sonnet 5.5 thought in 38% of requests. Claude Sonnet 5, also with no option set, thought in 41 of 121 requests with prompt caching off and in 40 of 120 with caching on.

The rate differed by model. Claude Opus 5.5, at its default `medium` effort, used thinking in 79% of requests on that job.